**Q: I want to build a spreadsheet of my open reconciliation items that matches the layout in Anthropic's finance plugin. What columns should it have?**

The aging report template in the reconciliation skill of Anthropic's finance plugin gives each reconciling item one row with eight columns: Item #, Description, Amount, Date Originated, Age (Days), Category, Status and Owner. The template, with its placeholder row, looks like this:

```
| Item # | Description | Amount | Date Originated | Age (Days) | Category | Status | Owner |
|---|---|---|---|---|---|---|---|
| 1 | [Detail] | $X,XXX | [Date] | XX | [Type] | [Status] | [Name] |
```

The skill categorizes reconciling items as timing differences, adjustments required, or items that require investigation, and its aging statuses are Current, Aging, Overdue and Stale. The Owner column holds a name.